After blocking the `vendor/` folder, Jonas was surprised to see lines from vendored files scroll past when Claude ran `grep -r` in the shell. He wonders whether his rule is broken.

It isn't. His `Read` deny rule in Claude Code, `Read(./**/vendor/**/*)` in `permissions.deny`, has a defined reach. It covers Claude's built-in file tools. In Bash, it can cover file commands that Claude Code recognizes, such as `cat` and `head`, when a denied path appears as an argument, and it can cover the target of a redirection such as `< file`.

Searches are weaker. For the built-in Grep and Glob tools, Claude Code makes only a best-effort attempt to leave denied paths out of the results. A Bash search such as `grep -r` or `find`, run over a directory that contains denied files, includes them in its output, which is what Jonas saw.